**Q: What mistakes should I avoid when wording interview questions, according to the hiring skill in Anthropic's small-business plugin?**

The question writing tips in the plugin's job-post-builder skill flag two wording problems.

The first is the leading question, one that signals the answer the interviewer wants. The skill's example of what to avoid is "We value collaboration — how collaborative are you?", which announces the company's preference before asking the candidate to rate themselves on it.

The second is bundling. The tips say to ask one question at a time and not to combine two questions into one. If you want both the story and the outcome, ask for the story first and then use a follow-up probe such as "What was the outcome?"